# Three header methods for SharedArrayBuffer in the Zoom Meeting SDK Web, compared

SharedArrayBuffer, the web API for shared memory in JavaScript, requires cross-origin isolation. The Meeting SDK Web reference in the partner-built Zoom plugin (part of Anthropic's knowledge-work-plugins repository) names five ways to enable it. Service workers, for GitHub Pages and static hosts, and Chrome Origin Trials, temporary and for testing only, need no custom headers. The other three are permanent, need custom headers, and are compared here.

| Method | Best for | Advantage | Drawback or limit |
|---|---|---|---|
| Cross-Origin Isolation (recommended) | Production | Industry standard, works across all browsers | May break third-party iframes or content without CORS headers |
| Credentialless headers | Production with third-party content | More compatible with third-party content | Same browser support as the `require-corp` method |
| Document-Isolation-Policy | Chrome/Edge 137+ with iframes | Allows third-party iframes, videos and payment gateways | Desktop Chrome/Edge 137+ only |

The recommended method adds two headers to all responses from the server:

```
Cross-Origin-Opener-Policy: same-origin
Cross-Origin-Embedder-Policy: require-corp
```

Credentialless headers keep the first line and change only the value of the second:

```
Cross-Origin-Opener-Policy: same-origin
Cross-Origin-Embedder-Policy: credentialless
```

Document-Isolation-Policy uses a different header, sent with one of two values:

```
Document-Isolation-Policy: isolate-and-require-corp
# OR
Document-Isolation-Policy: isolate-and-credentialless
```

The assessments in the table are the reference's own. The trade-off it describes is between browser reach and tolerance of embedded content: `require-corp` works across all browsers but can break third-party material, whereas Document-Isolation-Policy permits third-party embeds but is confined to desktop Chrome and Edge from version 137.